**Q: Budget is tight and I'm tuning Claude for speed. Should levels above the default effort be dropped from the test or kept?**

Keep them in the test, and price them. Effort sets how many tokens Claude spends, and in a loop it usually changes the number of calls too, so a latency sweep covers the accepted levels above the model's default as well as below it. A higher level is a lever that costs money, though. Record what it adds per task on your eval and count that against your cost limit. If a higher level shortens tasks but pushes cost past the limit, it doesn't fit your budget. Include only levels the model accepts with the `thinking` setting your code sends.